**We reach Amazon Bedrock through a VPC endpoint set in `inferenceBedrockBaseUrl`. Does Claude Desktop treat that like a proxy and hide `/resume` for sessions saved on SSH hosts?**

That depends on the endpoint and your version. Resuming a host-saved Claude Code session requires the device to send requests straight to Amazon Bedrock, and these VPC endpoints count as doing so:

* `bedrock-runtime` counts. Resuming itself requires Claude Desktop 6.28899.6 or later.
* `bedrock-runtime-fips` counts with Claude Desktop 7.37095.0 or later.
* `bedrock-mantle` counts with Claude Desktop 7.37095.0 or later.

A proxy or gateway address doesn't count and hides `/resume`. In every case, `inferenceProvider` must be `bedrock` or `mantle`, and the host must run Linux or macOS.